**My project needs Claude to operate a browser, and maybe a whole desktop later. Is that possible from the Anthropic Python SDK, or is it limited to tools I write as functions?**

Both are possible. The browser use tool and the computer use tool can be run with the Anthropic Python SDK through the SDK toolsets, and Anthropic's guide "Browser and computer use with the SDK toolsets" explains how. For tools of your own, the SDK has helpers as well: the `@beta_tool` decorator builds a tool schema from a Python function's signature and docstring, and the beta method `client.beta.messages.tool_runner(...)` calls those functions when a response asks for them.